**I always thought vector databases were for document search. Why would one show up in a Claude API ticket classifier?**

Here it stores classification examples. Examples are the most effective way to improve a Claude ticket classifier's performance, but highly variable support requests create a practical problem: it can be hard to fit enough examples into a single prompt to cover them.

A vector database offers a way around that. You keep a dataset of examples in it, and when a ticket arrives you run a similarity search, meaning a lookup of the stored examples that most resemble the incoming query. The most relevant ones are retrieved for that ticket's prompt. A ticket about a duplicate charge would then be classified alongside payment-related examples instead of a fixed general set.